**Our legal department keeps its matters and contracts in LawVu. If we connect it to Claude, can people just ask about them in ordinary language?**

Yes. LawVu's Claude marketplace listing says the connection gives Claude access to the operational data an in-house legal team relies on every day, and that users can search and retrieve matters and contracts in natural language. The listing names two further uses of that data. Users can have Claude generate status summaries and reports, and they can retrieve answers grounded in the team's internal legal knowledge base. According to the listing, all of this happens without leaving Claude.